**Pull request template: lowering effort in a Claude-powered app**

Use this template when a change comes out of an eval-driven cost-reduction search. The example lowers effort by one notch on the same model and prompt. "Incumbent" means the configuration being replaced.

**Registered before the run** (link the dated plan)

- Quality band: ____
- Cost margin: ____
- Pricing basis (which price sheet, cache-adjusted or not, promo or standard): ____
- Predicted mechanism for the saving: ____

**Results**

- *Quality band.* Give the held-out score for the candidate and the incumbent. The candidate passes if it lands inside the named band. Reviewers should confirm that the band was written down before the run and not fitted to the outcome.
- *Cost margin.* Give both costs at the pricing basis above. Passing requires the candidate to be strictly cheaper by more than the registered margin. A slight reduction inside the margin fails.
- *Mechanism.* Name the measurement that should have moved and show that it did. For a prompt edit justified by "this edit removes duplicate lookups", that measurement is the tool-call count, and a lower bill does not stand in for it. State the equivalent evidence for this effort cut.

All three boxes must pass before the change is adopted.

**What this PR may claim**

The figures here decide whether this single change is adopted. They are not the result of the search. The headline comes from the final joint confirm at Step 5 of the search order, which tests the whole (model, prompt, effort) configuration at n>=3, uses held-out cases if any exist, and reports against the same quality-band, cost-margin and mechanism gates.